**One dependency bump across ninety packages**

Ravi updates a shared library in a monorepo where each of ninety packages keeps its own review rules in its folder. His pull request edits a file in every package, and the check reads **Too many policy files apply; split the change**.

Claude Approvals limits each pull request to 64 policy files totaling at most 1 MiB. The count covers policy files in the changed files' directories and in all parent directories, except the root policy file. Past either limit, the **Claude Approvals** check can show **Action required**, with the title Ravi saw or with **Policy files too large; split the change**.

He has two remedies. He can split the pull request by directory, so that each part stays within both limits, or the teams can reduce the number or size of those policy files.